**For ages I've written the first few words of Claude's reply myself so that it continues in my format. Is that trick safe on Claude Sonnet 5.6?**

That technique is called prefill, and on Claude Sonnet 5.6 it is a known source of rejected requests. Prefill is among the request settings that can return a 400 error when the model is `claude-sonnet-5-6`, alongside forced tool use and sampling parameters.

If your Claude API code supplies the opening of the model's response, treat it as something to review during the move. The Sonnet 5.6 migration guide addresses prefill under "Request requirements" at https://platform.claude.com/docs/en/models/sonnet-5-6/migration-guide#request-requirements, and it is worth reading before you change the model ID in production.